**Q: My filled-in clinic CLAUDE.md is under the plugin cache folder, not the config folder. Will the legal-clinic setup ignore it?**

No, the cold-start-interview skill in Anthropic's claude-for-legal repository has a migration step for that case. It applies when a populated CLAUDE.md, meaning one with no `[PLACEHOLDER]` markers, exists at the cache path but not at the config path:

```
cache:  ~/.claude/plugins/cache/claude-for-legal/legal-clinic/*/CLAUDE.md
config: ~/.claude/plugins/config/claude-for-legal/legal-clinic/CLAUDE.md
```

Under those conditions the skill tells Claude to copy the file to the config path and show you what was migrated.